Picture a code-review service that sends identical, lengthy review guidelines on every call to the Claude API. Those guidelines can be reused through prompt caching if they are placed in a text block and the final system block is marked as a breakpoint, meaning the end of the cached prefix. The JSON shape is a `system` array whose last entry carries `cache_control`:

```json
"system": [{"type": "text", "text": "<large shared prompt>", "cache_control": {"type": "ephemeral"}}]
```

If the requests also include tools, this marker caches them together with the system prompt.